**Is there a Claude plugin for working with Sentry from a terminal?**

Yes. The Claude plugin marketplace lists a plugin called Sentry CLI, and its one-line description reads: "Skills for using the Sentry CLI to interact with Sentry from the command line". CLI is short for command-line interface, so the subject is operating Sentry through commands typed in a terminal. What the plugin supplies is skill content, meaning guidance on how to use the Sentry CLI. The marketplace page for it is at https://claude.com/marketplace/plugins/sentry-cli, and it carries an "Add to Claude" button.